An independent biostatistics consultant wants an AI subscription. Some weeks are quiet, and in others he works all day on analyses and slide decks, so he is unsure which tier to pick.

Anthropic's Claude for Life Science Teams page lists Pro and Max. Claude Pro, described as "for everyday productivity," includes life sciences plugins and skills, file creation (docs, slides, spreadsheets and PDFs), research, Claude Code, and life sciences guides and docs. Claude Max has everything in Pro and adds 5x Pro usage every 5 hours and every week, higher output limits for all tasks, and early access to advanced Claude features. His choice turns on whether busy weeks call for those additions. Usage limits apply, and prices and plans are subject to change at Anthropic's discretion.